A restaurant manager opens the kitchen agent's supplier note, takes a phone call, and saves her edit ten minutes later. In between, an agent session had added a new fish vendor to the same note, and her save wiped that line out.

The fix in Claude Managed Agents memory stores (beta storage that persists across sessions) is optimistic concurrency: the write carries a check instead of taking a lock. Pass a `content_sha256` precondition on the update call, `POST /v1/memory_stores/{memory_store_id}/memories/{memory_id}`. The update applies only if the stored content hash still matches the one you read. The precondition has this shape in Python, where `mem` is the memory as it was read:

```python
precondition={"type": "content_sha256", "content_sha256": mem.content_sha256}
```

On a mismatch, re-read the memory and retry against the fresh state. Here that means loading the note with the fish vendor included and reapplying the manager's change.